MOI AI, short for Metrics, Optimization, and Intelligence, is the Triple Whale system that evolved into the company's suite of Claude-powered agents. It rested on earlier work: Triple Whale first built a consolidated data platform with proprietary pixel technology to capture comprehensive customer journey data, and then optimized that architecture for AI applications. Anthropic's case study describes this foundation as what enabled MOI to be developed.